`permissions.blockWritesOutsideWorkingDirectories` is a Claude Code setting that affects the two worktree tools. Once it is on, Claude Code removes `EnterWorktree` and `ExitWorktree` or refuses calls to them. `EnterWorktree` is the tool that creates an isolated git worktree or switches into an existing one, and `ExitWorktree` is the tool that leaves a worktree session, keeps or removes the worktree, and returns to the original directory.